**Q: System prompts and effort can both be changed through a message in the conversation now. What's the equivalent trick for changing the model?**

None exists. On the Claude API, prompt caches are model-scoped: an entry written for one model can't be read by another. A model switch therefore invalidates all three tiers (tools, system and messages), and nothing placed inside `messages[]` avoids that.

Design around it. Keep the agent's main loop, with its long cached history, on a single model. When a sub-task suits a cheaper model, spawn a subagent for it. For example, a main loop on Claude Opus 5.6 can hand a file-summarizing job to a subagent on Claude Haiku 5.5 and then continue on Opus 5.6 with its cached prefix still matching.